**Q: A teammate told me Anthropic's TypeScript SDK only parses Claude's JSON output if you use Zod. We're on Valibot. Do we have to migrate?**

You don't. The TypeScript SDK provides helpers for parsing structured JSON outputs from Claude using JSON Schema, Zod, or any library that implements Standard Schema, and Valibot and ArkType are examples of that last group.

Zod schemas go through `zodOutputFormat` from `@anthropic-ai/sdk/helpers/zod`, and plain JSON Schema goes through `jsonSchemaOutputFormat` from `@anthropic-ai/sdk/helpers/json-schema`. Both are used with `client.messages.parse()`. Standard Schema support is currently under the beta namespace: import `betaStandardSchemaOutputFormat` from `@anthropic-ai/sdk/helpers/beta/standard-schema` and call `client.beta.messages.parse()`. In each case the helper's result goes in `output_config.format`, and the parsed value appears on `message.parsed_output`.